**Q: My laptop already has an old Claude API key exported. If I add the Google Cloud flags for Claude Models on Google Cloud (Anthropic managed), `ant` will just prefer those, won't it?**

Don't count on it. An API key, an authentication token, a configuration profile, or Anthropic's federation variables can each take precedence over the Google Cloud settings. Leave those competing settings unset before you run a command.

To verify, run `ant auth status` and look for `(active)` on the `Google Cloud` row. Since you're using flags, repeat them on the status command so it checks the same settings:

```bash
unset ANTHROPIC_API_KEY
ant auth status \
  --google-cloud-project <project-id> \
  --google-cloud-workspace-id <workspace-id>
```